**Q: Must thinking be enabled first for effort to do anything?**

No. Claude's effort parameter works with or without thinking. Effort applies to every output token: text responses and explanations, tool calls and function arguments, and thinking when thinking is active. With no thinking in play, a lower level still trades some capability for faster, cheaper responses, and it also means fewer and terser tool calls. The two controls answer different questions. The `thinking` parameter decides whether Claude thinks in thinking blocks before answering, while effort decides how much work goes into the response overall. On any model that supports effort, such as Claude Opus 5.6, set `output_config.effort` in your Messages API request.